**`Name` appears twice in a C# tool definition**

`Name` is assigned at two levels in the documented pattern for the Claude C# SDK's tool runner, a beta helper that executes tools when Claude calls them. The outer assignment is on the `BetaRunnableTool`. The inner one is on the `BetaTool` stored in `Definition`, where it sits beside `Description` and `InputSchema`. Both hold an identical string, as the start of this tool shows:

```csharp
var calculateSumTool = new BetaRunnableTool
{
    Name = "calculate_sum",
    Definition = new BetaTool
    {
        Name = "calculate_sum",
        Description = "Add two numbers together.",
        // InputSchema follows
    },
    // Run follows
};
```